Monitoring quality through Zoom's Quality of Service Subscription (QSS) involves two jobs: receiving the events that QSS sends and working with its API endpoints. The Zoom plugin for Claude, a partner-built plugin in Anthropic's knowledge-work-plugins repository, assigns one skill to each job. Receiving events falls to the skill named webhooks, and the endpoint work falls to the skill named zoom-rest-api.